An agent built with Claude Managed Agents (beta) may call tools from its agent toolset (`agent_toolset_20260401`), from MCP servers (`mcp_toolset`), and from your own code as custom tools. You might want some of those calls to run freely, some to stop for a person's sign-off, and some to be judged by the server. The feature that expresses these choices for all three kinds of tools is the permission policy. Running freely is `always_allow`, stopping for approval is `always_ask`, and server judgment is `auto`. Amazon Bedrock handles parts of this differently.